A machine learning engineer must pick a model for a bug-finding product and wants a way to compare candidates fairly. Graphite faced the same choice for its AI code reviewer, and Anthropic's case study describes its method. The team built an evaluation framework of 500 pull requests, meaning proposed code changes, mixing synthetic and real-world examples. These contained known bugs that even experienced engineers struggled to spot, so the team could check what each model caught. After testing leading AI models against this set, Graphite found that only Claude met its standards for code review. Alyssa Baum, Lead AI Engineer at Graphite, explained why: “Claude was especially good at code understanding, which for code review is incredibly important.”